**Three Helm installs, three outcomes: MCP tunnels and an intercepting proxy**

Each case is a Claude Enterprise MCP tunnel whose HTTP forward proxy intercepts TLS. An image with inspected connections must trust the proxy's certificate authority (CA), but that trust exposes tokens to the proxy, so only the required images are rebuilt. `tunnel-gateway` runs the setup component and `mcp-proxy`, and `tunnel-client` is the tunnel client. A setup token is the credential that can add or revoke a CA on the tunnel.

**Case A: own certificates, no setup token, tunnel client exempt.** No image changes. The gateway needs the CA only on setup-token installs, and the client needs it only when all connections are inspected. The team goes straight to configuring the forward proxy.

**Case B: running install, token revoked, everything inspected.** The setup component created this install's CA, so revoking the token doesn't move it out of the setup-token category; without the proxy's CA, a future setup run can fail. Both images are rebuilt: the gateway because of the setup-token status, the client because of full inspection. In `values.yaml`, the team fills in `repository` and `digest` under `gateway.image` for the gateway and under `tunnel.client.image` for the client, reusing the `gateway` and `tunnel` keys already present. It then renders the chart to see that the images carry its own digests.

**Case C: new install, setup token, tunnel client exempt.** Only `tunnel-gateway` is rebuilt. No `values.yaml` has been written, so pinning consists of noting the image's repository and digest, with no file edits. A Docker Compose team without `docker-compose.yaml` and `.env` would do the same.